# Tutorial: from an empty directory to imported Anthropic resources

This tutorial sets up the Anthropic Terraform provider and brings objects that already exist under Terraform's management.

**1. Declare the provider.** Its address is `anthropics/anthropic`:

```hcl
terraform {
  required_providers {
    anthropic = {
      source = "anthropics/anthropic"
    }
  }
}
```

Repeat the `source` line in the `required_providers` block of each module that uses the provider's resources or data sources. A module without it sends Terraform looking for `hashicorp/anthropic`, and `terraform init` fails.

**2. Initialize and commit.** Run `terraform init`. It picks the newest provider release and writes that choice to `.terraform.lock.hcl`. Commit the file, and every machine stays on that release until someone runs `terraform init -upgrade`.

**3. Name the object to import.** An `import` block pairs a Terraform address with an import ID, which each resource's Terraform Registry reference page shows. These values are examples:

```hcl
import {
  to = anthropic_workspace.research
  id = "wrkspc_01AbCdEf23GhIj"
}
```

**4. Let Terraform write the resource block.**

```bash
terraform plan -generate-config-out=generated.tf
```

**5. Complete `generated.tf`.** Secrets, skill files and URLs are missing from it. For three common resource kinds:

* An agent has `null` URLs in `mcp_servers`, because URLs are sensitive. Enter them.
* A skill arrives without its files, which can't be imported. Add them in its `file` blocks.
* A deployment lacks the secrets for its GitHub repository, since no secret can be imported. Supply them through the write-only arguments, whose names end in `_wo`.

**6. Check and finish.** Run `terraform plan` to review the result, and then `terraform apply` to complete the import.